**"Authentication failed" in a pod's logs, with no further detail**

Logs from a Kubernetes workload may show a `401` response of type `authentication_error` whose message reads `Authentication failed`. When the workload authenticates to the Claude API through Workload Identity Federation (WIF), this response means the token exchange failed, and it does not explain the cause. Anthropic shows the deny reason in the Claude Console. The place to read it is the authentication history page: `https://platform.claude.com/keys/workload-identity?tab=history`.